# Writing a running-call detector in Python for compacted threads

An agent on a Claude API message thread (beta header `message-threads-2026-08-12`) with threshold compaction (beta header `compact-2026-01-12`) normally responds to a `compaction` block by creating a new thread from the summary. With async tools, one lookup has to come first. An async call can have multiple `tool_result` blocks, and it is running as long as the latest one before the block has `status: "running"`.

This helper reads your own stored copy of the messages, held as dictionaries:

```python
def running_calls(sent_messages):
    latest = {}
    for message in sent_messages:
        if isinstance(message["content"], str):
            continue
        for block in message["content"]:
            if block["type"] == "tool_result":
                latest[block["tool_use_id"]] = block.get("status")
    return [call for call, status in latest.items() if status == "running"]
```

Later results overwrite earlier ones, so only the newest status survives. Pass in every message sent on the thread, and include those of the request that reached the trigger.

An empty list, with a summary in the block, clears you to create the new thread. A non-empty list means leaving thread mode for now: send the full conversation without `thread`, keep the `compact_20260112` edit, and place the block after the earlier messages. Return to a thread only at a later block that has a summary and no running call.

Two shortcuts fail. Adding the call's turns after the block doesn't help, because a thread started from the block has no record of running calls and can't accept their later results. Keeping the earlier messages inside a create request fails as well: when the block has a summary, the API serves that request without storing a thread, gives no sign of it, and answers each continue request with a 404 error.